**Companion agent modules in `claude_agent_sdk/`**

The companion agent modules in Anthropic's Claude Agent SDK cookbook are code packages that accompany the foundations recipes, such as `research_agent/`, `chief_of_staff_agent/` and `observability_agent/`. They can be used outside the notebooks. To do so, run Python from the `claude_agent_sdk/` directory of the claude-cookbooks repository, which lets the companion packages resolve as imports. The setup guide marks this step as optional.